**Managed Agents MCP server (`cma-mcp`): new location**

The Managed Agents MCP server is an example MCP (Model Context Protocol) server for Claude Managed Agents, Anthropic's hosted runtime for stateful, tool-using agents. It used to live at `managed_agents/cma-mcp` in the anthropics/claude-cookbooks repository. The example has since moved to the Claude Quickstarts repository, where its path is:

```
claude-quickstarts/managed-agents/mcp-server-typescript
```

The README at the old cookbooks path now points readers to that directory.